**Saw "PTC" in a Claude API discussion. Meaning?**

PTC stands for programmatic tool calling. It is the Claude API feature that lets tools be invoked from code in an executed script. The defining idea is where the call comes from: a script runs, and the code in that script invokes the tools. If your need sounds like "I want tool calls to be made from running code," PTC is the feature to look up. The Programmatic Tool Calling page in the Claude Platform docs covers setup, the script execution model, tool invocation from code, and when the approach pays, which helps you decide whether to adopt it.